**Q: Claude reaches for my order lookup tool at odd moments. The description already says what it does. What else could it need?**

Saying what the tool does is only one of four things to cover. For Claude API tools, an extremely detailed `description` is the most important factor in tool performance, and it should explain:

1. What the tool does.
2. When to use it, and when not to.
3. What each parameter means and how it affects the tool's behavior.
4. Any important caveats or limitations.

Your symptom points at the second item. Add sentences stating the situations that call for an order lookup and the ones that don't. Then go through the parameters one at a time, and spell out anything that the tool can't return.